**From 8 filings to 42**

Eight short filings around the deal, 26 filings, 37 filings, or all 42 from the deal window: these are the alternatives to the default document set when building a wiki from a take-private deal's SEC filings. In order, they are the `quickstart`, `mini`, `standard` and `full` tiers. File count does not track volume, since `mini` holds less text than the 8-filing `core` tier, and `full` omits the FY2022 annual report that `core` includes. The tiers belong to the knowledge-wiki quickstart in anthropics/claude-quickstarts, whose default is fetched like this:

```bash
python3 fetch_data_room.py --tier=core
```